The checklist before offering end customers (your company's customers) zero data retention (ZDR) on Claude has three items:

1. **An organization for end-customer traffic.** Find out whether your own usage needs a separate organization.
2. **User profile IDs on requests.** Create user profiles and attribute requests, so that requests for the end customers you offer ZDR to carry a user profile ID.
3. **An admin who can accept the terms.**

You can get the terms while the first two items are still unfinished.